`previous_message_not_found` comes back from cache diagnostics when the earlier Messages API request, the one whose response `id` was passed as `previous_message_id`, ran in a different organization or workspace. The way to rule this out varies by platform. On the Claude API, put the two responses side by side and compare their `anthropic-workspace-id` headers. On Claude Models on Google Cloud (Anthropic managed), compare the workspace ID that appears in the two request URLs.